People type trip ideas into a travel planning app in every imaginable way: half sentences, mixed dates, stray remarks. The developer would like to send something tidier than that when the app asks a model to plan the itinerary.

Pairing Apple's Foundation Models framework with Claude addresses this. The framework, which gives Swift code native access to models, returns typed Swift values from `@Generable` annotations. Anthropic's June 8, 2026 announcement of its Swift package draws the consequence: developers arrive at the Claude API call with clean inputs instead of raw user text. The order of steps matters. Apple's on-device model makes a first pass, for example extracting the destination and dates as typed values. The developer then passes those typed outputs into a Claude request, so Claude starts from the extracted values rather than from whatever the traveler typed.